Getting rid of a vault credential on Claude Models on Google Cloud (Anthropic managed) can mean archiving it or deleting it, and Google Cloud IAM checks a different permission for each. Archiving requires `vaults.archive`. For deletion, `vaults.delete` is the wrong guess, since `DELETE /v1/vaults/{vault_id}/credentials/{credential_id}` belongs to the same permission as three `POST` routes: `/v1/vaults/{vault_id}`, `/v1/vaults/{vault_id}/credentials` and `/v1/vaults/{vault_id}/credentials/{credential_id}`. The permission shared by those four routes is `vaults.update`.